A travel company's export script promises reviewers the conversations that booking agents hold with Claude in their browser. A spot check shows fewer records than expected. The script queries only `/v1/compliance/apps/sessions/local` and keeps records whose `product_surface` is `claude_in_chrome`.

That value covers the classic side panel and scheduled shortcuts of Claude in Chrome, running on the user's machine. It is one of three possibilities: in the Compliance API, a Claude in Chrome conversation can be a local session, a remote session, or a chat.

To look in all three places, the developer also queries the remote session endpoints at `/v1/compliance/apps/sessions/remote` and the chat endpoints. One Compliance Access Key with the `read:compliance_user_data` scope works for all of them. The session endpoints are limited to Claude Enterprise organizations, and their coverage of Claude in Chrome is in beta.